**If I block one path on a host in Claude Tag, the other paths stay completely unaffected, yes?**

They aren't blocked by that entry, but they are affected. With a block entry that covers only some methods or paths, Agent Proxy decrypts requests to the rest of the host, as it does for an allow entry. That breaks client certificates and certificate pinning, so some tools can fail.

A partial block is also less dependable, since the service might expose the same action by a different method or path. Block the whole host when you can. A new block entry defaults to every port, method and path, so this body for `POST /domains` in the Claude Tag API (beta, Claude Enterprise only) does it:

```json
{"match": {"hosts": ["api.example.com"]}, "action": {"type": "block"}}
```